**Clearing finished Claude Code cloud sessions from the sidebar**

Finished work can be taken out of the claude.ai/code sidebar in a reversible way. A Claude Code cloud session removed like this moves out of the sidebar's session list but can still be found at https://claude.ai/code/sessions?surface=archived, where **Unarchive** in its **⋯** menu restores it to the sidebar. The removal itself starts by hovering over the session in the sidebar and opening its **⋯** menu, in which the option is named **Archive**.